To fetch a repository and push changes back, a Claude Code cloud session running on your own infrastructure relies on git credentials that you supply, which can be minted for each session. The runner uses them over HTTPS or SSH against your git host. If git traffic for a github.com repository travels by way of `api.anthropic.com` rather than straight to the host, the Anthropic git proxy is in use. Both routes belong to self-hosted environments, an off-by-default public beta for Team and Enterprise plans.